**MCP tunnel compromise response: credential exposure triggers**

The compromise response for a Claude Enterprise MCP tunnel, which shuts the tunnel down and replaces it, applies in two credential exposure cases. The first is that a connect token and a setup token could both have been exposed. The second is that the private key of your certificate authority (CA) or server certificate could have been exposed. That second case also covers the places that can hold the key: the `mcp-tunnel` Secret and the `data/` directory.